Five steps in the Claude Desktop app add S&P Global's skills to Claude Cowork: open the Cowork tab, click Customize with Plugins, choose Personal under Browse Plugins, press the plus sign "+", and authenticate with S&P Global credentials at the prompt. The prerequisites are Claude Desktop on macOS or Windows and a paid plan, meaning Pro, Max, Team or Enterprise. What gets installed is the S&P Global Plugin.